**Which scopes for Zoom clinical notes? One for the whole API?**

Don't count on a single scope. The Zoom Healthcare API reference in the Zoom plugin for Claude, part of Anthropic's knowledge-work-plugins repository, notes that scope names are defined per operation and frequently use granular scope names. The reference doesn't list the scopes itself. It tells developers to check the Zoom API Hub operation page for the exact scopes before implementation. For an app that lists notes with `GET /clinical_notes/notes` and updates them with `PATCH /clinical_notes/notes/{noteId}`, that means looking up each of those operations on API Hub before writing the integration.